**An old design doc of ours specifies Claude Sonnet 4.5 with tools. Can we still build on it, and what token overhead should we write in?**

Claude Sonnet 4.5 is retired, with one exception: Amazon Bedrock (bedrock-runtime). Check the design doc's platform against that before you rely on the model.

As for overhead, requests that provide at least one tool get an automatically added system prompt that enables tool use. On Claude Sonnet 4.5 it is 496 tokens when `tool_choice` is `auto` or `none`, and 588 tokens when `tool_choice` is `any` or `tool`. That prompt is only one part of the tool-related tokens, since tool definitions, `tool_use` blocks and `tool_result` blocks are counted in addition to it.